Zoom Commerce deal registration uses two granular OAuth scopes, according to the Zoom plugin's `granular-scopes.md` reference in Anthropic's knowledge-work-plugins repository. `zoom_commerce:read:deal_registration:admin` covers getting a registration's details, getting all valid deal registrations for a partner, and retrieving the valid Zoom Campaigns that a registration can be associated with. `zoom_commerce:write:deal_registration:admin` covers both creating a new deal registration for a partner and updating an existing one.